**Migration plan: from an API key in code to company-issued tokens (Anthropic Rust SDK)**

*Current state.* An internal Rust tool calls the Claude API with a key passed to the client builder. It uses `ClientBuilder::from_env()` instead of the shorter `Client::from_env()?`, because the builder is the route for configuring a client in code.

```rust
let client = ClientBuilder::from_env()
    .api_key("my-anthropic-api-key")
    .build()?;
```

The tool's key is a service account key scoped to the organization. For that kind of key, as for a personal key with the same scope, requests carry the workspace ID in the `anthropic-workspace-id` header, and the SDK offers a per-request option to select the workspace.

*Target state.* Requests go to a gateway behind the company's sign-in, using access tokens that the tool obtains itself.

*Steps.*

1. Run `cargo add anyhow oauth2`.
2. Build an OAuth client named `oauth` from `BasicClient::new(ClientId::new(...))`, then chain `.set_client_secret(ClientSecret::new(...))` and `.set_token_uri(token_url)`.
3. Build a `reqwest` client named `http` with `.redirect(redirect::Policy::none())`, so that a redirect can't carry the client secret elsewhere.
4. Replace the `.api_key()` call with the gateway address and a token function that returns an `anthropic::credentials::AccessToken`:

```rust
let client = ClientBuilder::from_env()
    .base_url("https://gateway.example.com")
    .credentials(async move || {
        let request = oauth.exchange_client_credentials();
        let token = request.request_async(&http).await?;
        let access_token = AccessToken::new(token.access_token().secret());
        anyhow::Ok(match token.expires_in() {
            Some(lifetime) => access_token.expires_in(lifetime),
            None => access_token,
        })
    })
    .build()?;
```

*Out of scope.* The tool needs no refresh timer. The client caches what the function returns, and it refreshes on two triggers: approaching expiry and a 401 response.

*Risk.* The SDK is in beta, and minor releases before 1.0 can break existing code.